**`claude plugin init`: can it generate a skill under `skills/`, or do I make that by hand?**

It can generate one. Add `--with skills` when you run the Claude Code scaffolding command in your shell:

```bash
claude plugin init my-tool --with skills
```

A plain `claude plugin init my-tool` creates `~/.claude/skills/my-tool/` with a `.claude-plugin/plugin.json` manifest and a root `SKILL.md`. Passing `--with skills` has the command scaffold a skill under the plugin's `skills/` directory for you. Skills in that directory are invoked with the plugin name as a prefix, in the form `/my-tool:example`. The `--with` option accepts other values besides `skills`; the Claude Code plugin commands reference lists them.